The on-call rotation for a parcel-tracking chatbot wants Claude usage on the same kind of screen as its other metrics. Someone proposes a custom poller with hand-built charts, and nobody volunteers to maintain it.

Ready-to-use partner integrations monitor Claude API usage and cost with no custom code. Three of them lean toward observability:

| Partner | What it offers |
| --- | --- |
| Datadog | LLM Observability with automatic tracing and monitoring |
| Grafana Cloud | Agentless integration with out-of-the-box dashboards and alerts |
| Honeycomb | Advanced querying and visualization through OpenTelemetry |

The parcel team mostly wants prebuilt dashboards and alerts without running an agent, which matches Grafana Cloud. Datadog would suit a priority on automatic tracing, and Honeycomb a priority on querying through OpenTelemetry.